Cron jobs, infrastructure and extra tooling such as MCP servers were, by Anthropic's account, things developers had to manage on their own when automating the software development cycle with Claude Code before April 14, 2026. On that date Anthropic released, in research preview, automations that come with access to a user's repos and connectors and can be packaged to run on a schedule or trigger. These are routines in Claude Code.